A high school biology teacher has a unit on cell division next week and no time to place text boxes and pick colors slide by slide. He knows what the lesson should cover and would rather say it in a few sentences than build it by hand.

The Zoho Show plugin in the Claude marketplace is aimed at this case. According to its listing, it connects Claude to Zoho Show so that a user can "build presentations just by describing what you need." The listing says the deck comes together with slides, text, shapes, themes and layouts, "all without leaving the chat."

So the teacher adds the plugin with the listing's "Add to Claude" button and describes the lesson he wants in the conversation with Claude.